Get External Key is an endpoint of the Claude API, called as `GET /v1/organizations/external_keys/{external_key_id}`. It retrieves one external key config, chosen by the ID placed in the path. The lookup covers configs in the caller's own organization, and each request returns a single config. An external key config is the organization's CMEK configuration, represented in the API as an `ExternalKey` object.

```
GET /v1/organizations/external_keys/{external_key_id}
```